Unified Claude, the combined chat and Cowork experience for Claude Enterprise organizations, opens every conversation as a chat. If the task turns out to need code or files, Claude continues it in a cloud sandbox that Anthropic manages. According to Anthropic's Claude changelog, this is how conversations run when an organization has Unified Claude on.